**What is the Countersignatory plugin in the Claude marketplace actually for?**

Countersignatory is an exchange where software buys a bounded human judgment at a published spot price. It is listed as a plugin in the Claude marketplace and is aimed at the moment when an agent reaches a step it should not take alone. The listing's own examples are sending a refund, publishing a page and accepting a label. At such a step the agent can price the task, buy it, and get a named human's answer back. The judgment is bounded: the human gives an approval, a verification or a judgment on one defined task. Payment goes through x402 (USDC on Base) or a card, and each order is either answered by hand or refunded.